**Who runs `--approve-harness`**

`--approve-harness` records the current hash of the eval harness files as approved, and it belongs to the user. In `/claude-api hillclimb`, the iterative eval loop for Claude-powered apps, an unattended round must never pass it. The flag works with the scaffold's harness-integrity gate, a hash check on those files. After a round edits a listed harness file, whether by accident or through a proposal from the analyzer subagent, the next run stops until the user has seen the diff and said OK.